The ledger in Anthropic's openshell-policy quickstart (claude-quickstarts repository) is the audit log, and it also serves as the place where control state is read from. That state includes stops, breaker counts and the record of which sandboxes agentpolicy made. Losing part of the ledger therefore lifts stops and replaces sandboxes. According to the architecture document, control state belongs in a small store of its own that refuses when it goes missing, a change that would also let the ledger be rotated.